Input tokens are split three ways in every usage item of the Claude API's legacy Messages usage report (`GET /v1/organizations/usage_report/messages`). Tokens processed without the cache are counted in `uncached_input_tokens`, tokens read from the cache in `cache_read_input_tokens`, and tokens for cache creation in the `cache_creation` object. Generated tokens are counted in `output_tokens`. The number of web search requests made is a server-side tool metric, found at `server_tool_use.web_search_requests`.

```json
{
  "server_tool_use": {
    "web_search_requests": 10
  }
}
```